The incident.io connector for Claude covers four incident response tasks, according to its Claude marketplace listing. Users can declare and triage incidents, acknowledge pages (the listing's shorthand is "ack pages"), check who is on call, and track follow-ups. The listing says all four can be done without switching tools.